**My process hit an exception while holding a wait call, and the saved history has a call with no result. How do I prevent that?**

Delay the append. An async tool loop on the Claude Messages API should put Claude's response into `messages` only after every tool call in it has a result. A hold, where you leave a `wait` call unanswered until background work finishes or the time limit passes, happens before that point.

Anthropic's Python tutorial does the hold, builds all the results, and finishes the iteration with its two history helpers:

```python
add_response(response.content)
add_results([*first_results, *late_results])
```

If an error interrupts the hold, neither line has run. The response containing the wait call was never stored, so the history has no unanswered call.